`pause_turn` is a Claude API `stop_reason` that the beta tool runner in the TypeScript SDK resumes by itself from `@anthropic-ai/sdk` 0.121.0. A check that halts a streaming loop on tool-call turns with unexpected stop reasons should therefore let `pause_turn` through together with `tool_use`.

```typescript
class TruncatedToolInput extends Error {}

const hasToolUse = message.content.some((b) => b.type === "tool_use");
if (hasToolUse && message.stop_reason !== "tool_use" && message.stop_reason !== "pause_turn") {
  throw new TruncatedToolInput(`tool input cut off by ${message.stop_reason}`);
}
```